Drone shots of crop fields flow into a farm monitoring tool, and its image blocks set `"oversized_image": "error"`. The developer expected the size-measuring step to return a number for every shot and leave refusals to the real request. Instead, some shots fail while being measured.

The Claude API's token counting endpoint, `messages/count_tokens`, behaves this way on purpose. An embedded image block that sets `"oversized_image": "error"` is rejected at count time exactly as the Messages API would reject it.

Two things follow for the tool. Its counting code needs to handle a rejection as well as an `input_tokens` result. A rejection there also shows that the same block would be refused when the message is created, so the tool can set that shot aside early. The shots must be embedded as base64, since this endpoint refuses `url` and `file` image sources.